Searching a PHP codebase for `safeguards_storage` finds nothing, which puzzles a developer at a secondhand-vinyl marketplace. An Admin API request that changed a Claude workspace's settings has reported that some changes might have been saved and others not, and its message says to set that field to `none` first.

The field belongs to customer-owned storage in Enterprise Frontier Safeguards (beta), and its spelling varies by SDK language:

| Language | Field name |
| --- | --- |
| Java, PHP | `safeguardsStorage` |
| C#, Go | `SafeguardsStorage` |

In PHP, then, the developer sets `safeguardsStorage` to `none` and afterward sends the original request again, unchanged. There's no need to work out which parts succeeded, since saved changes aren't repeated. This resend advice doesn't extend to a create request that returns `workspace_created_incomplete`: repeating that one makes a second workspace.